Having a recommended fix applied automatically after a code review is possible in Claude Code, provided that code generation instructions are available. That condition is stated in the Claude marketplace listing of the plugin that offers the feature. The plugin is CodeRabbit, which reviews code changes with AI and groups its findings into critical issues, suggestions and positive feedback.